Before parsing the input of a `tool_use` block from a remote (cloud) session transcript, confirm that the input arrived whole. The Compliance API's messages endpoint for Claude Enterprise organizations cuts tool blocks at the limits set by `tool_use_input_max_bytes` and `tool_result_max_bytes`, and a partial input will not be valid JSON. You can skip such inputs, or raise the cap and refetch. A block shortened by either cap is marked with `"truncated": true`.